To track how much each department uses its meeting-minutes summarizer, a town council's IT technician has been counting words with `wc -w` on prompts and replies. The totals are only guesses.

The actual figures come back with the response. A Claude Messages API response has a `usage` object, in which `usage.input_tokens` gives the token count for the input and `usage.output_tokens` gives the token count for the output. A shell script reads both with `jq`:

```bash
response=$(curl -s https://api.anthropic.com/v1/messages \
  -H "Content-Type: application/json" \
  -H "x-api-key: $ANTHROPIC_API_KEY" \
  -H "anthropic-version: 2026-10-21" \
  -d '{"model":"claude-opus-5-6","max_tokens":16000,"messages":[{"role":"user","content":"Summarize: the parks budget passed 5 to 2."}]}')

input_tokens=$(echo "$response" | jq -r '.usage.input_tokens')
output_tokens=$(echo "$response" | jq -r '.usage.output_tokens')
echo "parks,$input_tokens,$output_tokens" >> usage.csv
```

The technician can drop the word count and total these columns per department.